**Briefing: where the deal-sourcing skill uses web search, Gmail and Slack**

The `deal-sourcing` skill in Anthropic's anthropics/financial-services repository is a private equity workflow, found in the private-equity plugin, for finding target companies and drafting emails to their founders. It directs Claude to three outside tools.

**Web search** is for discovery. Claude is told to find companies that match the user's criteria and to look at industry reports, conference attendee lists, trade publications and competitor landscapes.

**Slack** is for the CRM check, the step before outreach that establishes whether the firm already knows a target. Claude searches it for internal mentions or prior discussions.

**Gmail** has three roles:

1. During the CRM check, it is searched for prior correspondence with the company or founder. The searches of Gmail and Slack are supplemented by asking the user whether they or their team have had prior contact, and any existing relationships, prior passes or known context are flagged.
2. During drafting, it supplies samples of the user's writing. If the user has sent outreach emails before, Claude is to study them and match their tone and style, a practice the skill calls voice matching. The samples are found by searching "sent" emails for keywords like "reaching out", "introduction" and "partnership".
3. After drafting, it holds the result. When Gmail isn't available, the draft is output as text for the user to copy.

Wherever a draft ends up, the same guidelines govern it: a short, specific subject line that refers to the company or sector instead of "Investment Opportunity", no attachments on first touch, and a call to action that is clear but low-pressure.